# Code Walkthrough: The `ChatManager` Example in the Zoom Plugin for Claude

`ChatManager` is an example class in `skills/video-sdk/web/examples/chat.md`, the Zoom Video SDK for Web chat guide in the video-sdk skill of the partner-built Zoom plugin for Claude. The plugin, kept in Anthropic's knowledge-work-plugins GitHub repository, assists with planning, building and debugging Zoom integrations.

**Setup.** The constructor takes the main SDK client, and `init()` does three things in order:

```javascript
init() {
  this.chatClient = this.client.getChatClient();
  this.setupEventListeners();
  this.loadHistory();
}
```

The first line fetches the chat client, a step the SDK guide places after joining the session. The second registers listeners for `chat-on-message`, `chat-privilege-change`, `chat-file-upload-progress` and `chat-file-download-progress`. The third fills the message list from `getHistory()`.

**Guarded text.** `sendMessage(text, receiverId = null)` reads the current chat privilege and throws "Chat is disabled" if it is `ChatPrivilege.NoOne`. Otherwise it uses `send` when given a receiver ID and `sendToAll` when not.

**Guarded files.** `sendFile` relies on two chat client calls: `isFileTransferEnabled()`, which says whether transfer is on, and `getFileTransferSetting()`, whose result includes `maxFileSize`. It throws when transfer is off or when the file is larger than the limit in bytes.

```javascript
async sendFile(file, receiverId) {
  if (!this.chatClient.isFileTransferEnabled()) {
    throw new Error('File transfer is disabled');
  }

  const settings = this.chatClient.getFileTransferSetting();
  if (file.size > settings.maxFileSize) {
    throw new Error(`File too large. Max: ${settings.maxFileSize} bytes`);
  }

  return await this.chatClient.sendFile(file, receiverId);
}
```

**What the app supplies.** `onMessageReceived`, `onPrivilegeChange`, `onUploadProgress`, `onDownloadProgress` and `renderMessages` are left for the app to override or implement.